A newsletter platform lets an agent ask the backend to mail a campaign to subscribers. An editor interrupts the agent halfway, the call shows an error result that no backend code sent, and emails keep going out.

In Claude Managed Agents (beta, header `managed-agents-2026-04-01`), a session with async tools, set through the `async_tools` field, can give a call an error result that the developer didn't send. The causes are:

- The server closed the call, such as at an interrupt.
- The call was denied.
- A built-in or MCP call failed.

Here the interrupt led the server to close the call. The mailing job runs in the platform's own backend, so stopping it falls to the developer's code. The backend should watch the session's stream for such error results and cancel the matching job whenever the work must not continue.